Enabling AI assistants to perform complex scientific tasks is what one Claude marketplace listing claims for its bundle. The bundle does this by way of the Model Context Protocol, abbreviated MCP, through which it exposes the capability of an ecosystem for building AI scientist systems. Both the ecosystem and the bundle's listing go by the name ToolUniverse.